**Handoff note: finishing the latency search on the ticket router while I'm away**

You are taking over a measured latency search for our Claude API ticket router. The method weighs many latency changes ("levers") on the router's eval, in fixed stages.

**Already done.** No candidate may be compared until four things exist, and all four do: an agreed plan, a baseline run of the current setup, five decision rules written into the report, and a priced plan with the cost of the final re-run held in reserve. Please don't spend that reserve on earlier stages. The plan includes every lever that fits the router's shape, the ones the owner named, and newer ones. Each excluded lever has its own line with a reason.

**Still to run, in this order:**

1. Caching.
2. One joint sweep of model x effort x thinking.
3. Each remaining change, measured once.
4. Sets of those changes switched on together, tried on the best model, effort and thinking settings from step 2.

**Closing steps.** Pick two results: the best one costing no more than today, and the best one inside the cost limit per task. Take each kept change out once to learn its share. Then run both results again in a fresh pass. Only the fresh-pass figures are the reported ones, and the owner chooses what happens next.

**Budget.** The owner approved an amount in dollars and an amount of time, covering the whole plan (a smaller plan listing its omissions was the other option). If the work outgrows either, take it back for re-approval and show what fits and what would be dropped. If no one is reachable, cut the plan down to the approved size and record that cut in the report.